An **API Services** app integration, created in the Okta Admin Console, is the Okta identity of a workload that federates to the Claude API through Workload Identity Federation. It is an OIDC, machine-to-machine service app. On creation, Okta generates a **Client ID**, which should be recorded, since Okta uses it as the `sub` claim of the app's `client_credentials` tokens. The menus leading to this step depend on the Okta org configuration and the admin console version.